Ten minutes after a big settings change, a DevOps engineer at a home health agency notices that a long-running job is still reaching outside websites. Meanwhile, teammates are pressing him to switch on cloud work immediately.

The Primary Owner has just applied the unified HIPAA configuration to their Claude Enterprise organization, and the job's behavior is expected. Sessions and scheduled runs that started before, or just after, the configuration was applied aren't stopped, and they can keep their earlier network access. He shouldn't assume that applying the configuration cut them off.

His teammates have to wait. After the configuration is applied, the organization should check which features are on and wait one hour before turning on any cloud feature, such as unified Claude, Claude Code cloud sessions, cloud scheduled tasks, or Remote Control.